The Admin API on Claude Platform can check a workspace ID taken from the `anthropic-workspace-id` response header in two ways:

- **`scope` field of Developer API keys:** it carries the ID of the workspace that a key is scoped to, the default workspace included, so the header value can be matched against it.
- **Get Workspace:** pass the ID with an Admin API key. The default workspace comes back with `"name": "Default"`.